**Where the 22/22 moderation score comes from**

A score of 100%, with 22 correct decisions out of 22, was recorded across three fictional moderation domains: ten ad samples, six marketplace listings and six community comments, named `ad_creatives`, `product_listings` and `ugc`. Each decision was compared with an expected label. The figure belongs to the committed full evaluation run of "Content policy enforcement with Claude" in the Claude Cookbook, a pipeline that pairs Claude-compiled rules and Claude-extracted fields with a deterministic engine. Because the brands, policies and samples were invented, the score describes synthetic data, and the rules don't represent real advertising or moderation requirements.